**The authorization endpoint belongs to the browser**

In OAuth, the authorization endpoint is the URL where a person signs in. When a Claude Enterprise member connects to an MCP server behind an MCP tunnel, the member's browser calls this endpoint, and Claude does not. Its location therefore has to suit the browser: it must be public, or it must sit on a corporate network that the member's device is on.